**Looking up one skill, then removing it**

Hana runs operations for a translation agency and is cleaning up after a finished project. She has the ID of one skill and wants to fetch it to confirm it is the right one before getting rid of it.

The Claude platform's Skills API covers both steps with one path, `/v1/skills/{skill_id}`, where `{skill_id}` is replaced by the ID of the skill. Get Skill uses the **GET** method on that path, and Delete Skill uses **DELETE**.

```
GET    /v1/skills/{skill_id}
DELETE /v1/skills/{skill_id}
```

Her script first sends the GET request with the ID filled in. Once she is satisfied, it sends DELETE to the identical URL. Only the HTTP method separates retrieving the skill from deleting it, which is a reason for Hana to keep the two calls in clearly named functions.